**Q: I'd like to organize one MCP server's tools into two `mcp_toolset` entries, one for reading and one for writing. Will Claude's API take that?**

That layout breaks a rule of the MCP connector, the beta Messages API feature (`mcp-client-2025-11-20`) for calling tools on remote MCP servers. Every server in `mcp_servers` must be referenced by exactly one `mcp_toolset`, so two entries for the same server are one too many, and zero is too few.

The link is made by name: a toolset's `mcp_server_name` has to equal a `name` in `mcp_servers`. A correct pair in Python looks like this:

```python
mcp_servers=[{"type": "url", "url": "https://example/sse", "name": "example-mcp"}],
tools=[{"type": "mcp_toolset", "mcp_server_name": "example-mcp"}],
```

Per-tool settings go inside the single toolset, through its optional `configs` field, which is keyed by tool name.